MaestrIA is a web app that gives ordinary people master-level home repair diagnostics and gives skilled tradespeople a way to demonstrate their expertise. It won the "Keep Thinking" Prize at Anthropic's Built with Opus 4.7 Claude Code hackathon. Its builder, Benjamin Torralbo, was a 20-year-old from Chiloé, Chile, with no prior programming experience, who grew up apprenticing alongside his father, Juan Rodrigo Torralbo, a certified Maestro Mayor carpenter.